**Building a "created by" column for a Claude Enterprise plugin report**

A report that attributes each plugin to its creator has several cases to handle in Plugins API data. Some plugins, such as those synchronized from Git, have no recorded creator and give `null`. People in claude.ai come through as `{"type": "user_actor", "user_id": "user_...", "email_address": "..."}`, sometimes with a `null` email address. API keys come through as `{"type": "api_actor", "api_key_id": "apikey_..."}`. The code should tolerate further actor types, which might appear. All of these cases come from the plugin's `created_by` field.